**Q: Which package name do I put in pip for Claude? I don't want to guess and pull in something unrelated.**

The package is named `anthropic`, after the company and not the model. It is the Anthropic Python SDK for the Claude API, and the import name matches the install name.

```bash
pip install anthropic
```

```python
import anthropic

client = anthropic.Anthropic()
```

The last line creates a client, the object through which your Python code sends requests to the Claude API. Called with no arguments, it takes its credentials from the environment: `ANTHROPIC_API_KEY`, or `ANTHROPIC_AUTH_TOKEN`, or an `ant auth login` profile.